**Worked example: two institutions, two sets of monitoring rules**

Parcha helps banks and fintechs onboard customers with stronger compliance, and its customers include Airwallex, Pipe, Flutterwave and Alloy. Anthropic's customer case study on Parcha uses transaction monitoring to show how the company applies the Claude Agent SDK.

**The shared need.** All financial institutions have to monitor transactions and conduct customer due diligence. They differ in how they do it.

**The two rule sets.** The case study contrasts two unnamed institutions:

- The first flags transactions over $10,000 to certain countries.
- The second monitors velocity patterns or merchant categories.

**The earlier approach.** Each of these variations called for its own custom code. Traditional methods left engineering teams with rigid workflows made for one customer and nearly impossible to adapt for another. Parcha had put two years into its own workflow engine, and it still needed that engine to work more naturally and flexibly for all of its customers.

**The Agent SDK approach.** Parcha's system, now powered by the Agent SDK, accommodates both rule sets through configuration rather than reconstruction. The company built a service that extends Agent SDK functionality to any fintech standard operating procedure. By the case study's account, the system:

1. monitors transactions across multiple dimensions;
2. evaluates counterparties through complex decision trees;
3. performs in-depth analysis of businesses and individuals with bank-grade accuracy;
4. handles varying compliance requirements without rebuilding core systems.

In the example, the difference between the $10,000 rule and the velocity or merchant-category rule becomes a difference in configuration on one core system.